**Where did the MCP handshake data go? Which fields does each request carry now?**

SEP-2575, created 2025-06-18 to make the Model Context Protocol stateless, moved them into every request's `_meta` object:

```ts
export interface RequestMetaObject extends MetaObject {
  progressToken?: ProgressToken;
  "io.modelcontextprotocol/protocolVersion": string;
  "io.modelcontextprotocol/clientInfo": Implementation;
  "io.modelcontextprotocol/clientCapabilities": ClientCapabilities;
  "io.modelcontextprotocol/logLevel"?: LoggingLevel;
}
```

Three are required: the protocol version string, the client info that identifies the client software, and the client's capabilities for this request. The log level is optional, and so is `progressToken`, which the object retains. This TypeScript shape reflects the proposal as finalized, and the current MCP specification is authoritative for anything changed later.